At a fixed-income fund, a portfolio manager asks whether one bond pays enough for its risk compared with the alternatives. The fund's strategist has a wider question: what do conditions across whole industries suggest about the market overall?

Both questions appear among the uses that the Claude marketplace lists for Moody's Credit MCP. The portfolio manager's question falls under investment research, for which the product provides data-driven assessments to evaluate relative value and risk. Relative value means how attractive one investment is when set against others.

The strategist's question falls under market analysis. In that use, Moody's Credit MCP serves to analyze sector trends and credit risk signals in order to assess broader market conditions. The two uses differ in focus: investment research weighs value against risk, and market analysis reads sectors and signals for the wider picture.